Looking up feedback portals in Craft.io, a product management platform, starts from tool names that match what is retrieved. Portals are listed with `list_feedback_portals`. Categories, companies, custom fields, forms and importances correspond to `get_portal_categories`, `get_portal_companies`, `get_portal_custom_fields`, `get_portal_forms` and `get_portal_importances`. Claude gets these tools from the Craft.io MCP (Model Context Protocol) server, shown in the Claude marketplace.